Enrollment week is busy at a university, and Daniel, who maintains the registrar's web tools, hears that advisers are getting errors when they try to look at a form alongside students. The log shows 1004, 1012, 1013 and 1015, and he wants to know what separates them.

The tool is built on the Zoom Cobrowse SDK, which has two roles, customer and agent. According to the zoom-cobrowse-sdk skill in the partner-built Zoom plugin (GitHub repository anthropics/knowledge-work-plugins), all four are session errors:

- 1004 is `SESSION_COUNT_LIMIT`
- 1012 is `SESSION_CUSTOMER_COUNT_LIMIT`
- 1013 is `SESSION_AGENT_COUNT_LIMIT`
- 1015 is `SESSION_DUPLICATE_USER`

Three of the names refer to a count limit: on sessions, on customers and on agents. The fourth, 1015, names a duplicate user. Daniel looks up each code in the skill's `troubleshooting/error-codes.md` before changing anything.